**Route lookup order in the MCP tunnel proxy**

Route lookup in MCP tunnels on Claude Platform (research preview) picks an upstream MCP server from the proxy's `routes` map in two steps:

1. The incoming hostname is compared with the keys for an exact match.
2. Otherwise the `tunnel_domain` suffix (the tunnel's base domain) is stripped, and the subdomain left over is matched.

Nothing but the hostname takes part in the decision. The proxy passes the request path and the query string on to the upstream without altering them.